**Keeping Claude Code from improvising authentication logic**

Rather than allow Claude Code to improvise something like authentication logic, a team can hand it examples that have been tested and are compliant, and have it follow those. Collected in one repository, the approved patterns become a reference that Claude Code can draw on. Anthropic's guide "Scaling agentic coding across your organization" recommends this practice under the heading of security pattern libraries.